**Q: Why do LLM security scans flag so many things that aren't real problems for us?**

According to Anthropic's guide "Using LLMs to secure source code" (May 27, 2026), written about working with Claude Opus, the most common cause of false positives is that the model lacks a good understanding of your trust boundaries, meaning which inputs and parties your system trusts. It might flag code because it assumes a client could send corrupted values, or that an attacker could control the config, when those inputs are trusted in your environment. The error also runs the other way: a model that assumes an internet-facing service is internal-only will under-report true vulnerabilities. The guide's diagnosis for both cases is that "the model is wrong about the threat model, not the code."